A domain claim under Claude centralized management (in beta on Enterprise plans) is started by parent owners and admins in the parent console at admin.claude.com, instead of from a child organization's settings. They choose one child organization for accounts to migrate to. The claim covers every Free, Pro, Max, and Ultra account on the domains verified at that point. Each person picks Bring what you can or Start fresh. Their personal account closes either way, not everything can move, and bringing data requires a seat in the chosen organization.